**Q: My attendee join works. As I understand the Zoom plugin's Android example, starting a meeting as host needs an extra token that the backend handles. Correct?**

Correct. The start (host) flow in the Android Join/Start Pattern, from the partner-built Zoom plugin in Anthropic's knowledge-work-plugins repository, has the backend resolve two things: the host token, called `ZAK`, and a role-aware signature. The attendee flow, by comparison, lists only a short-lived SDK signature/JWT as the backend's job. Once the backend has resolved the token and signature, the Android app executes the start flow. At that step the pattern also tells the app to validate host privilege errors explicitly.